**Fountain Copilot, AI Recruiter and Agent Studio compared**

Fountain, a frontline workforce management platform, runs its AI-native platform on Claude. Anthropic's case study on the company identifies three key capabilities through which Claude powers that platform.

| Capability | What it does | Detail from the case study |
|---|---|---|
| Fountain Copilot | Serves as the orchestration agent | Users set up, operate, optimize and support frontline operations through natural language |
| AI Recruiter | Speaks with applicants | The interface works at any hour with no time constraints |
| Agent Studio | Lets customers build and test their own bespoke agents | Any Claude model can be used |

Copilot faces the people who run frontline operations. A user gives instructions in ordinary language, and Claude coordinates the resulting actions across specialized agents.

AI Recruiter faces applicants, who can complete screening at their own convenience. Will Jensen, Senior Director of Strategic Projects at Fountain, said the company's reports show that the majority of applicants choose to speak with the AI Recruiter instead of a human. On the screening side, Claude also powers automation that reviews applications, matches criteria and routes each candidate based on fit.

Agent Studio differs from the other two in who creates the agent. Here Fountain's customers do the building, and Claude models run inside the agents that they generate. The case study names Sonnet and Opus as models with which users can build additional agentic capabilities.